**Q: I'm new to the Anthropic Terraform provider. When I read a Slack workspace for Claude Tag, how can I tell where its guest policy was set?**

Look at the read-only `sources.guest_policy` block of the `anthropic_beta_claude_tag_slack_workspace` data source. The `guest_policy` setting governs what Claude does in a channel while a Slack guest is in it, and the nearest settings level that sets it decides. `sources.guest_policy` names that level through six nested attributes: `default`, `slack_channel`, `slack_default`, `slack_grid_channel`, `slack_parent_channel` and `slack_workspace`. With `include_inherited = true`, every member of `sources` names the level a value comes from. The provider is in public beta.

```hcl
data "anthropic_beta_claude_tag_slack_workspace" "example" {
  find_one_by = {
    slack_workspace_id = "T0123ABCD"
  }
  include_inherited = true
}

output "guest_policy_source" {
  value = data.anthropic_beta_claude_tag_slack_workspace.example.sources.guest_policy
}
```